Picture a misrouted integration in which a customer's calls to Claude Platform all succeed while their data follows the wrong retention settings, goes to the wrong bucket and falls under the wrong key. This happens when the calls pass through an unlinked workspace, which accepts them and applies its own configuration. A success response therefore can't reveal the mistake. Under Enterprise Frontier Safeguards, the correct setup has two parts: the customer's linked workspace carries the traffic, and no request goes out without the customer's user profile ID.